**`listAllMeetings` in the Zoom plugin**

`listAllMeetings(accessToken, userId = 'me')` is a Node.js example function in the rest-api skill of the partner-built Zoom plugin (anthropics/knowledge-work-plugins). It collects every page of a user's scheduled Zoom meetings. Each loop iteration calls `GET /v2/users/${userId}/meetings` with `type: 'scheduled'` and `page_size: 300`, appends `data.meetings` to a running array, and reads `next_page_token` from the response. A non-empty token goes into the next request as a query parameter; an empty one ends the loop.

```javascript
const data = await response.json();
allMeetings = allMeetings.concat(data.meetings);

nextPageToken = data.next_page_token;
if (!nextPageToken) break;
```